A project coordinator would like Claude to summarize the status of her team's work in Asana, but she hesitates at the authorization screen. She isn't sure whether saying yes is an all-or-nothing decision.

It isn't. Connecting Claude to an external service through a connector does grant real access: Claude can read data in that service and sometimes modify it. That access is scoped, meaning the permissions are specific to what the connector needs. She can also toggle individual permissions on and off within each application's menu. During setup she should review the specific permissions Claude is requesting before she authorizes them, and afterward she can use the toggles to switch off any individual permission she doesn't want active.